# Worked example: bringing a Docker Compose stack back after a restore

An operator runs self-hosted Claude Managed Agents with Docker Compose. She has rolled back an upgrade by restoring the database backup taken before it, and the restored database now has the original name. Between the backup and the restore, her team archived one agent. Her old release, the one that the backup came from, is later than 0.16.0, so the current service names apply. Had it been earlier than 0.16.0, she would switch to that release's earlier service and command names.

She does not start the whole stack. The restored records need correcting before any sandbox runs, so in her first terminal she starts one service:

```bash
docker compose up --build -d cma-server
```

A stack that uses `docker-compose.scale.yml` needs its load balancer as well. For that layout, the command ends with `lb`:

```bash
docker compose up --build -d cma-server lb
```

Next she opens a second terminal and points her client at the server. She never runs `docker compose` in this terminal, because doing so would pass the client's variables to the server. Compose commands stay in the first terminal.

Now she compares the server's state with what the team expects. Agents, environments, vault credentials and sessions all match the moment of the backup, so the agent that the team archived afterward is no longer archived. She archives it again from the second terminal and repeats every other change made after the backup.

After she has also corrected the environment keys and saved the `/workspace` files that she needs, she returns to the first terminal and starts the rest of the stack with `docker compose up --build -d`.